**Q: How is the memory/ directory in Anthropic's productivity plugin organized, and where would I find a nickname?**

The plugin's memory-management skill treats `memory/` as the full storage, in contrast to `CLAUDE.md`, the small hot cache of frequently used items. A person is recorded in `glossary.md` plus a profile at `people/{name}.md`. A project is recorded in `glossary.md` plus a file at `projects/{name}.md`. The complete list of acronyms and terms is in `glossary.md`.

All nicknames are stored in `glossary.md` too, so that is the place to look. A nickname also appears in the Key People part of `CLAUDE.md`, but only if the person is among the top 30 contacts.